A technology reporter is compiling examples of large companies that build their own agent infrastructure as well as using ready-made coding tools. She needs a named case and a clear record of who said what.

Spotify is one example, and the statement comes from Boris Cherny, Creator of Claude Code at Anthropic. In his Office Hours interview with Niklas Gustavsson, Spotify's Chief Architect and VP of Engineering, Cherny turned to the infrastructure Spotify had built and said, "Obviously you built Honk." He traced a line from the earliest days of experimenting with models, to building Honk, to building background agents on the Claude Agent SDK. Cherny then asked what in the culture or the people leads to this. Gustavsson began his answer with Spotify's efforts to automate code maintenance.